The LaunchDarkly plugin for Claude does two things when installed. It connects Claude to LaunchDarkly's hosted MCP server, at mcp.launchdarkly.com, and it adds skills for CodeControl and AgentControl. CodeControl covers feature flags and rollouts, while AgentControl covers configs for agents. According to its marketplace listing, the purpose is to let users control releases, experiments, and AI behavior in production without leaving their editor.